Two founders of a climbing-gym membership app are deciding whether members should be able to enter only through their Claude accounts, and one of them asks how settled that login option is. Sign in with Claude on Claude Platform is a Beta Service, which means it is prerelease software. Its endpoints, its parameters and its behavior can change while the beta lasts, and it might not be suitable for production use. A founder who builds the only door to the app on it takes on that possibility of change. The service is provided under the company's agreement with Anthropic, such as the Commercial Terms of Service (https://www.anthropic.com/legal/commercial-terms), and under the Service Specific Terms (https://www.anthropic.com/legal/service-specific-terms). Those are the documents for the founders to read before they decide.